**Pausing TypeScript input until Claude finishes**

With streaming input in the TypeScript Claude Agent SDK, two pieces of code have to coordinate when a follow-up must wait for Claude's current response. The async generator passed as the `prompt` sends messages, while the `for await` loop over `query()` reads what comes back. The loop learns that a response is finished when it sees `message.type === "result"`. What links the two is a promise: the generator awaits it before its next `yield`, and the loop calls the promise's resolve function on that result message.